An administrator who wants no SSH host to run its `WorktreeCreate` hook for Claude Desktop remote sessions makes the change in Claude Desktop's configuration rather than host by host. That hook creates the folder for a session started with **Worktree** on (Claude Desktop 18.57950.1 or later, Linux hosts), and it runs as the SSH user outside the sandbox. To switch it off across all hosts, the administrator puts `EnterWorktree` in the `disabledBuiltinTools` setting.